"Building AI agents for startups", an article Anthropic published in November 2025, treats a startup's first agent deployments as a learning exercise. According to the article, these starter projects show the team how agents work, where they struggle and how to integrate them effectively, all without mission-critical pressure. Anthropic describes that experience as the foundation for more ambitious applications, the ones where getting it right matters more and oversight is harder.